The fhir-developer-skill in Anthropic's anthropics/healthcare repository advises using `Literal`, not `const=True`, when writing Pydantic v2 models of FHIR resources. In its example Patient model, `Literal` fixes `resourceType` to "Patient" and limits the optional `gender` field to the four allowed values:

```python
from typing import Literal
from pydantic import BaseModel

class Patient(BaseModel):
    resourceType: Literal["Patient"] = "Patient"
    id: str | None = None
    gender: Literal["male", "female", "other", "unknown"] | None = None
```